The quiz generator of an e-learning site is written in PHP and builds each quiz over a few tool calls. Its maintainer wants Claude Sonnet 5.6 to pace a quiz to about 12,000 tokens and asks what the request must contain.

The feature is a task budget (beta), an advisory token total for a full agentic loop. A request needs the Messages API, a supported model such as `claude-sonnet-5-6`, the beta header `task-budgets-2026-03-13`, and a total of at least 20,000 tokens. The planned 12,000 would return a 400 error, because the 20,000 minimum holds on every supported model.

The smallest accepted setting, in JSON form:

```json
{
  "output_config": {
    "task_budget": {"type": "tokens", "total": 20000}
  }
}
```

In the PHP and Java SDKs, the field `task_budget.total` is written `taskBudget.total`. C# and Go call it `TaskBudget.Total`.